A machine learning engineer's team reaches Claude through an Anthropic-compatible gateway. He keeps a sticky note of the model IDs the gateway serves, because the picker in Claude Code doesn't list them.

Gateway model discovery replaces the note. It is off by default. Setting `CLAUDE_CODE_ENABLE_GATEWAY_MODEL_DISCOVERY` to `1` makes Claude Code fill the `/model` picker from the gateway's `/v1/models` endpoint, provided `ANTHROPIC_BASE_URL` points at an Anthropic-compatible gateway. His `ANTHROPIC_BASE_URL` is already set, so he adds one line:

```bash
export CLAUDE_CODE_ENABLE_GATEWAY_MODEL_DISCOVERY=1
claude
```

Running `/model` now shows models discovered from the gateway. If one he expected is missing, the cause may be an allowlist: any `availableModels` list the session receives still filters the discovered models.